A design reviewer opens the record of a finished variant run and sees no problems listed. She cannot tell from that alone whether the CAD file was tested and found sound or was never tested.

The design-space-explore skill in Anthropic's Claude for Manufacturing plugin settles this with a field named `parametric_check.ran`. The parametric check is the step before generation that tests whether each requested parameter really regenerates geometry. Once that step executes, `parametric_check.ran` is always `true`, even when every parameter checks out clean.

The skill's reasoning is that a CAD model that passed the check and one that was never checked look identical unless the check itself is on the record. It follows the plugin's shared file `absent-is-not-zero.md`: an absent verification is not the same fact as a confirmed one, and the manifest needs to be able to tell them apart.